**`github_repository` entries: one per mounted repository**

A `github_repository` entry tells Claude Managed Agents (beta, header `managed-agents-2026-04-01`) to clone one GitHub repository into a session's sandbox. Sessions are not limited to a single entry. To mount more repositories, a developer places one more `github_repository` entry for each of them in the session's `resources` array, which the C# and Go SDKs spell `Resources`. Two repositories need two entries, and three need three. The full list belongs in the request that creates the session, because the set of mounted repositories stays fixed for that session's lifetime.